# How to lint web tool domain lists in Python before saving an agent

Claude Managed Agents answers a bad `allowed_domains` or `blocked_domains` list with a 400 `invalid_request_error`. This happens on agent create or update, and on any session create or update that supplies `tools`. The message points to the list and a zero-based position, as in `allowed_domains.0: IP addresses are not supported...`. A local check in plain Python catches many mistakes earlier.

```python
import ipaddress

SUFFIXES = (".localhost", ".local", ".internal", ".localdomain", ".invalid")

def lint(tool, domains):
    if domains is None:                      # no restriction
        return
    assert 1 <= len(domains) <= 64
    assert len(set(domains)) == len(domains), "duplicate"
    for i, d in enumerate(domains):
        assert 1 <= len(d) <= 255 and d.isascii(), i
        host, _, path = d.lower().removesuffix("/").partition("/")
        assert ":" not in host and "*" not in host, i
        assert "." in host and not host.endswith(SUFFIXES), i
        try:
            ipaddress.ip_address(host)
        except ValueError:
            pass
        else:
            raise AssertionError(i)
        if path:
            assert tool == "web_search", i
            assert not set(path) & set(" ?#$,|^!"), i
```

The size checks enforce 1-64 unique entries of 1-255 characters. An empty list fails, so use `null` or omit the field. The colon and asterisk test rejects `https://example.com`, `example.com:443` and `*.example.com`, because only plain hostnames qualify; case and one trailing slash are harmless. The dot test stops `localhost`, single-label names such as `intranet`, and bare TLDs such as `com`. Non-ASCII names need their `xn--` Punycode form. Paths are allowed for `web_search` alone, and since the provider matches them as URL patterns, plain hostnames remain preferable.

The lint is incomplete. The API also rejects registry suffixes like `co.uk` and IP addresses in any form, including spellings this script may miss.